The evaluation setup of the Claude Cookbook guide to retrieval augmented generation (RAG), published July 2, 2024, rests on one rule: the retrieval system and the end-to-end system are evaluated separately. The guide calls this separation critical for RAG applications. Retrieval covers which document chunks are fetched for a question, while the end-to-end system covers the full path from that question to the answer Claude gives.